**`linked_organization_spend_limit_reached` isn't only about spend limits**

`linked_organization_spend_limit_reached` is the error entry for a 402 on a Claude API request made with Linked billing, the beta Claude Platform OAuth feature that charges an app's usage to a linked organization. Despite the name, the API can also return this 402 when nothing on the billed organization's account is able to pay for the request. The response leaves the cause unstated, so it could be missing credit or a spend limit.